# How the Zoom plugin's meeting webhook server is organized

The Zoom plugin is a partner-built Claude plugin in the anthropics/knowledge-work-plugins repository. Its use case "Meeting Details with Event Subscription" combines two techniques: fetching meeting information through the Zoom REST API, and receiving webhooks, which are HTTP requests that Zoom sends when a meeting event occurs. Step 3 of the use case covers the webhook side.

The receiver is a Node.js Express server. It parses bodies with `express.json()`, uses the `crypto` module for hashing, listens on port 3000, and exposes the route `POST /webhooks/zoom`. The webhook secret comes from the `ZOOM_WEBHOOK_SECRET` environment variable.

Every request passes through three stages in a fixed order. The server first answers Zoom's URL validation challenge if that is what arrived. Otherwise it verifies the webhook signature. Only a request that passes verification reaches the third stage, where the meeting event goes to a handler.

Dispatch begins by extracting two values and a key:

```javascript
const { event, payload } = req.body;
const meetingId = String(payload.object.id);
```

A `switch` on `event` recognizes four names: `meeting.started`, `meeting.ended`, `meeting.participant_joined` and `meeting.participant_left`. Any other event name is written to the log as unhandled.

The handler for `meeting.started` creates the record that the other three handlers later update. It copies `topic`, `host_id` and `start_time` from `payload.object`, adds an empty `participants` array, and sets the status to `in_progress`. A commented-out line marks an optional extra step at this point: calling `getMeetingDetails(meetingId, accessToken)`, the use case's REST API function, to fetch full meeting details for additional context.